An amateur number theorist, retired from accounting, has written a proof that covers a whole family of series at once. A friend remarks that the zeta function seems to belong to that family, and she wonders whether that is good news or a warning.

It is a warning, according to Pattern 4 of the verifier patterns in Anthropic's math-olympiad plugin, from the claude-plugins-official repository. That pattern, "Would it prove a famous open problem?", specializes a claimed theorem to the most famous object in its class. The error it is shown catching is a bound "for all Dirichlet series with property P" that, applied to ζ, would prove Lindelöf. The cause given is that the proof treated arithmetic input as generic. Her next move is to find the step that uses a generic property and ask whether ζ really has it.